**Lacuna Research: a research knowledge graph for Claude**

Lacuna Research is a connector on the Claude marketplace for searching the machine learning and AI literature. Its listing describes it as literature search over 2.3 million ML and AI papers, with full text, author profiles and research directions.

Behind the connector is Lacuna, a knowledge graph of machine learning and AI research. A knowledge graph stores entities together with the links between them, and here the entities include papers, authors, venues and research directions. The listing names three purposes for Lacuna: literature review, related work and prior-work checks.

The scale of the graph, as its marketplace listing reports it, is over 2.3 million papers and preprints, 215,000 authors, 6,200 venues and 28,000 research directions. That coverage spans deep learning, computer science and AI.

The papers and preprints come from arXiv, from OpenReview and from major ML venues. Five venues are named as examples, NeurIPS, ICML, ICLR, CVPR and ACL, and the listing adds "and more", so the five are not the complete set.

Two conditions apply to every tool that the connector gives Claude. The tools are read-only, which means that they retrieve information and do not change it. They are also accessible without an account.